Access to a page's DOM, its `window` object and its page variables is available to scripts run through the beta browser toolset of the Claude API. Such a script executes in the page context, and the reference states that "The code runs with access to the DOM, `window`, and page variables." The action that runs JavaScript with this access is `javascript_exec`.